Dmitri's travel bot tidies old messages before every call, trimming spaces and sometimes adding a polite closing. Now requests that follow a tool call get a 400, although he never touches what Claude wrote.

The cause is thinking-block binding in the Claude API. On Claude Sonnet 5.5, a thinking block (the reasoning returned under extended thinking) is bound to its conversation prefix: the system prompt, the tools array and every earlier message. When `thinking.block_binding.prefix_mismatch_behavior` is `"error"`, replaying an intact block after any earlier edit is rejected. A Claude Cookbook test triggered this merely by appending " Thanks!" to the user's question.

Accounts created on or after August 31, 2026 get the 400 by default. Older accounts opt in with the `thinking-binding-controls-2026-08-01` beta header. Dmitri should resend earlier turns exactly as Claude first saw them.